**Our MCP interest group has a half-formed extension idea. Is there somewhere official to tinker with it before writing a formal proposal?**

Yes. SEP-2133, the Model Context Protocol extensions proposal created 2025-01-21 and now in Final status, defines experimental extensions for this stage. They are an incubation pathway in which Working Groups and Interest Groups can explore ideas, build prototypes and collaborate on an extension concept before submitting a formal SEP. Because the work happens under neutral governance with clear anti-trust protection and IP clarity, people from different companies can build it together. SEP-2133 is preserved as a record of the design as accepted, so check the current MCP specification for later changes.